A permission prompt in Claude Code can be the last step of a sandbox violation. The sequence begins when a sandboxed process tries to reach a resource that is restricted. The operation is stopped at the OS level with an `EPERM` error, the violation is recorded through a platform-specific logging mechanism, and the user is notified, which in Claude Code is what triggers the prompt. This block, log and notify sequence is how Anthropic Sandbox Runtime (srt) handles violations.